The office manager at a small animal rescue assumed that old Claude chats would disappear after a while, the way some messaging tools clear themselves. Months later she noticed that conversations from the first week were still in her history.

That is expected on the Claude Team plan, which has no auto-delete. Conversations stay in the organization's account until the staff member who had them deletes them. If the rescue wants old chats gone, staff have to delete them themselves. The Enterprise plan adds a second way for conversations to be removed: besides deletion by the staff member, the organization's retention period removes them. An organization that wants chats cleared automatically after a set time would get that through Enterprise's retention period, not through Team.